**Quick one: which ready-made IAM policies exist for Claude Platform on AWS? Our security reviewer wants the exact names.**

There are five, and AWS supplies them as managed policies covering common access patterns:

- `AnthropicFullAccess`
- `AnthropicReadOnlyAccess`
- `AnthropicInferenceAccess`
- `AnthropicLimitedAccess`
- `AnthropicSelfHostedEnvironmentAccess`

Claude Platform on AWS is the Anthropic-operated Claude platform that you reach through an AWS account, with AWS IAM handling access control. When none of the five matches what your reviewer wants, you can write a custom policy in standard IAM syntax that grants or denies specific API actions on specific workspaces. Those actions sit in the `aws-external-anthropic` namespace, for example `aws-external-anthropic:CreateInference`.